**Q: When I read a Bedrock memory store with the Anthropic Terraform provider, I believe `managed-agents-2026-04-01` goes out in the beta header whether or not I list it. Is that right?**

That's right. The `anthropic_beta_bedrock_memory_store` data source, which retrieves a named container for agent memories on Amazon Bedrock, always sends `managed-agents-2026-04-01` in the `anthropic-beta` header.

For extra values, the data source has a single optional argument, `betas`, a List of String. Whatever you put in it is sent in the `anthropic-beta` header in addition to `managed-agents-2026-04-01` and the provider's own `betas`. The data source's list therefore adds to those values and does not replace them. The provider is in public beta, so breaking changes are possible.